Five days into June, a bookkeeper at a landscaping franchise closes May. Her Claude spend rows per project add up to the total, and the refresh time is June 3, so she locks the sheet. Two weeks later, a re-run gives slightly different May figures.

Nothing is broken. In the Usage and Cost Analytics API's reports by project and project tag (beta, header `analytics-usage-cost-2026-08-24`), no fixed date marks a month as final, so changes to a past month's rows are expected. Her two checks don't prove completeness: a month can be incomplete even if its rows add up and the response's `data_refreshed_at` timestamp is after the month's end. Usage and cost can still change later under the API's data freshness rules. Her import job should request closed months again and accept updated rows.